Claude understands context when it searches a connected inbox, so it can find related emails even without exact keyword matches. If invitations went out under the subject "Speaker Invitation: Summit 2025" and people answered under other subject lines, the replies are still findable. There is a condition: Claude needs clear direction about what to look for. The user should describe the wanted emails when starting a search through the Gmail integration.